Tomás, a technical writer who lacks write access to a GitHub repository, asked Claude to look after a colleague's pull request and got a refusal in reply.

The reply came from PR Steward, the Claude Code feature that watches pull requests, and it opened with `PR Steward didn't start: only someone with write access`. Tomás can't clear this himself. A person with write access has to add the `claude-pr-steward-watching` label to the pull request or comment `@claude steward`.

A similar-looking comment has a simpler answer. If the text reads `Claude PR Steward couldn't start, so it isn't watching this pull request`, the step is to try again, either by adding that same label or by commenting `@claude steward`.